**Q: Hi! Slightly confused. Is the hillclimb v2 schema the format my result files need to be in before I run anything?**

It isn't. The v2 schema describes what the built-in adapter produces. `adapter.load()` reads your files from disk and outputs state in that shape, and it is forgiving about what it reads.

The case id in `results.jsonl` is a good example. Any of three spellings works, so each of these lines identifies its case in a way the adapter accepts:

```json
{"case_id": "a1"}
{"id": "a1"}
{"prompt_id": "a1"}
```

Treat the schema as the contract between the adapter and the renderer that builds `report.html`, rather than as a set of rules for your input files.